**Our product catalog stores a link for every photo and spec sheet. On Bedrock runtime, can Claude take those links, or should I upload the files to Anthropic first and reference them?**

Neither route is open. On Amazon Bedrock's `bedrock-runtime` endpoint, reached through the `InvokeModel` and `Converse` APIs, URL sources are not supported for images or for documents, so a link can't serve as the input. The Files API is unsupported too, which rules out uploading through it and referencing the file later.

The restriction is on these two input sources. PDF support itself is available on Bedrock through both the Converse API and the InvokeModel API, so PDF spec sheets are usable as long as you don't supply them by URL or through the Files API.